A tooling maintainer has turned off Claude Code's own automatic updates but still wants the team's add-ons to refresh themselves. His startup script also needs to know which agent a session was launched with, and his app built on the SDK pins an older validation library.

Claude Code 2.1.2 touched all three. The `FORCE_AUTOUPDATE_PLUGINS` environment variable allows plugin autoupdate even when the main auto-updater is disabled. For the startup script, 2.1.2 added `agent_type` to the input of the SessionStart hook; the field is populated if `--agent` is specified, so his script gets a value when the session is started with that flag. For the SDK app, the release changed the minimum zod peer dependency to ^4.0.0, so his pinned zod version needs to satisfy ^4.0.0.